A board member at a mid-sized software company keeps hearing that AI could take over routine work across departments. He asks for one example where a chief executive actually drove such a change, and he wants to know which tasks moved.

Canto, a digital asset management software company, is such a case. According to Anthropic's "Voice of the CEO" customer story, Wain Kellum joined Canto in August 2022 and, as CEO, has moved the company toward an agentic operating model, meaning that AI agents carry out part of the company's work. The agents are Canto's own and run on Claude. The story names four kinds of work: they perform GTM (go-to-market) functions, handle half of the support tickets, commit code, and close out manual work in finance.